JSON-RPC error code `-32602`, named Invalid Params, is the code that Model Context Protocol (MCP) proposal SEP-2164 assigns to a missing resource. The proposal, created 2026-01-28 and now Final, words this at the MUST level: if the resource that a client asked for does not exist, the server has to answer with a JSON-RPC error carrying `-32602`. SEP-2164 records the design as accepted, while the current MCP specification and its changelog hold the authoritative requirements.